A sales enablement manager sees that a shared Claude project handled plenty of messages, but she wants to know which reps sent them so she can ask them to coach the rest.

Her administrator can add `group_by[]` to the Claude API's beta Get Chat Project Usage endpoint, which needs a Claude Enterprise plan and a `read:analytics` key. `group_by[]=user_id` breaks each project out per member, and `group_by[]=rbac_group_id` breaks it out per RBAC (role-based access control) group. Those two are the only supported dimensions; anything else returns 400, and the parameter takes at most 100 entries. Grouped rows carry the requested dimension values as extra fields, and they paginate through `next_page` just like ungrouped responses.

```bash
curl -G https://api.anthropic.com/v1/organizations/analytics/apps/chat/projects \
    -d 'date=2026-06-02' -d 'group_by[]=user_id' \
    -H 'anthropic-version: 2026-10-21' \
    -H "Authorization: Bearer $ANTHROPIC_API_KEY"
```